**Multiple project tag filters: AND or OR?**

*Several tag filters in one cost report request. AND or OR? Any cap?*

Both, depending on the key. In the Usage and Cost Analytics API's project tag beta (header `analytics-usage-cost-2026-08-24`), values under one key combine with OR, and separate keys combine with AND. Take these three entries, with sample keys and values:

```
tags[claude_project][cost_code][]=CC-4410
tags[claude_project][cost_code][]=CC-4420
tags[claude_project][team][]=search
```

Together they match usage where `cost_code` is `CC-4410` or `CC-4420`, and `team` is also `search`.

The cap is 20 tag values in total for a request, not 20 for each key. The example uses three of them. Send more than 20 and the API returns a `400` error.